**Our Claude service in Rust will deploy to Google Cloud next month, after a year on AWS. Which constructor should the platform client use so it finds whatever credentials the environment already provides?**

Use the `from_env()` constructors of that platform's client. In Anthropic's Rust SDK (the `anthropic` crate, in beta), each supported cloud platform has its own client in `anthropic::platforms`, and both `Client::from_env()` and `ClientBuilder::from_env()` look up the default AWS or Google credentials. Take the builder form when you want to set options before building, as in this Amazon Bedrock example:

```rust
let client = anthropic::platforms::bedrock_mantle::ClientBuilder::from_env()
    .region("us-east-1")
    .build()?;
```

Avoid `Client::builder()` as the starting point. It performs no credential lookup, so the default credentials in your AWS or Google environment are never picked up.